When a Zoom OAuth request carries a wrongly entered client ID or client secret, refers to an app that doesn't exist, or presents a client ID that differs from the authenticated client, Zoom rejects the client. The Zoom plugin's `oauth-errors.md` reference tells developers to check both credentials in the header first and to turn to Zoom only when the values are already right. The messages for this failure read "Invalid client." / "Invalid client secret.", and the codes are 4702 and 4704.